# A pairing session on a file-writing agent built with the Anthropic Python SDK

Two engineers were reading a script that streamed Claude Opus 5.6 (`claude-opus-5-6`) through `client.messages.stream(...)` with a `write_file` tool that takes a `path` and `contents`.

**Ines:** Why is the loop written by hand?

**Tomas:** This service doesn't use the SDK's tool runner, and we print tokens as they arrive while tools are available. That combination is the only case the manual loop is meant for. Each tool we define has `"eager_input_streaming": True`, so its input streams as it's generated.

**Ines:** Your `except ValueError` only covers `stream.get_final_message()`. The error comes out of the stream iterator, so the `try` has to wrap the stream itself.

**Tomas:** Once it's moved, does it catch every bad input?

**Ines:** No. The SDK raises `ValueError` only for JSON it can't parse at all. With eager streaming the server doesn't validate the input, so we still validate what the parser returns.

**Tomas:** I check it against the schema. Is that enough to write the file?

**Ines:** Validating the schema doesn't validate the path. `../../settings.py` is a perfectly good string. The model supplied that `path`, which makes it untrusted output, and we confine it to the project root first.

They added this check ahead of the write:

```python
from pathlib import Path

ROOT = Path.cwd().resolve()

def confined(path: str) -> Path:
    target = (ROOT / path).resolve()
    if not target.is_relative_to(ROOT):
        raise PermissionError("path is outside the project root")
    return target
```